Grain farmers ask a co-op's advisory app what wheat is fetching today and whether anything has moved the market this week. The app has a lookup tool for exactly this, described in three words: "Queries market feed". The developer wants Claude to use it for such questions and is considering keyword matching in front of the model.

The lever is the tool's `description` field in the Claude API. Claude uses the descriptions of user-defined tools to decide when to call them, so a description should be detailed and should spell out when to call the tool, not merely what it does:

```json
"description": "Looks up grain prices and market news. Call this when the user asks about current prices or recent events."
```

Recent Claude Opus models reach for tools more conservatively, and on them such trigger conditions measurably raise the should-call rate.